# Troubleshooting Claude Code hooks that miss failures

Claude Code gives unsuccessful outcomes their own hook events. A hook registered only on a success event has the wrong trigger for them.

**Symptom: a `PostToolUse` hook records nothing for a tool call that failed.**
`PostToolUse` fires after a tool call succeeds. Register the hook under `PostToolUseFailure` as well, since that event fires after a call fails. To act before execution, use `PreToolUse`, which can block the call. To act once per group of parallel calls, use `PostToolBatch`, which fires after the whole batch resolves and before the next model call.

**Symptom: an end-of-turn hook needs to cover errors and interruptions.**
`Stop` fires when Claude finishes responding. An API error that ends the turn fires `StopFailure`, and an interrupt that ends the main conversation's turn fires `Interrupt`. Add the hook under each ending you care about.

**Symptom: you cannot tell when auto mode refused a tool call.**
Listen for `PermissionDenied`. It fires when auto mode denies a tool call, and that includes denials made without a verdict from the classifier.

**Symptom: a `PermissionDenied` hook returns `retry: true`, but it has no effect.**
The JSON output `hookSpecificOutput.retry: true` tells the model that it may retry the denied call. Confirm first that `retry` sits inside `hookSpecificOutput`. If it does, consider whether the classifier produced a verdict, because Claude Code ignores `retry` when there was none. In that case the hook still fires and only the retry signal is dropped.